**pino is at debug level, yet the Anthropic client stays quiet**

*I created my logger with `level: "debug"` and passed it in. My app's debug lines print, but the SDK's don't. What else is filtering?*

The SDK's own `logLevel` is the other filter. In the Anthropic TypeScript SDK, a message passes two gates: `logLevel` decides what the SDK sends to your logger, and the logger's level can hide more. `logLevel` defaults to `'warn'`, and pino defaults to `"info"`, which hides debug messages. Set both:

```typescript
import pino from "pino";

const client = new Anthropic({
  logger: pino({ level: "debug" }).child({ name: "Anthropic" }),
  logLevel: "debug"
});
```

Even then, pino prints only the message text, so you won't see headers or bodies. The default logger, `globalThis.console`, does print them, with nested values shortened on Node.js and Bun.